**Q: I saw a file called gotchas.md mentioned next to something named invoice-chase. What is it?**

A: invoice-chase is one of the skills in Anthropic's small-business plugin, which is published in the GitHub repository anthropics/knowledge-work-plugins. The skill deals with chasing overdue invoices. Its reference file, `small-business/skills/invoice-chase/reference/gotchas.md`, describes itself as "Known failure modes for invoice-chase." The entries cover four systems: QuickBooks, PayPal, Stripe and Airwallex. They include test accounts that show up in QuickBooks receivables, PayPal rate limit errors, the same invoice appearing in both Stripe and QuickBooks, and voided Airwallex invoices that still read as unpaid. Each entry pairs the problem with what Claude is told to do about it.